**Incident review: connections left over after a failed unlink**

This is a hypothetical incident for a team that uses Linked billing, part of the Claude Platform OAuth Beta Service, whose behavior can change.

**What happened.** An offboarding job called the Claude API unlink endpoint, `POST /v1/user_profiles/{id}/unlink`, and received a `503`. The job was rerun two days later, got a `200` with an empty list, and was marked complete.

**Why that result was misleading.** A `503` from this endpoint means that only some of the connections might have ended. Retrying with backoff works within a day of the first request, though it also ends any connection that the customer has made in the meantime. Past one day, a repeat can answer `200` with an empty list while leaving unrevoked what remains of the connections that the failed call ended. Those connections can keep OAuth tokens or billing access.

**Fix.** After a `503`, the job now sends one revocation request for each `connection_id` stored before the failure. This works at any time, ends what is left, and spares newer connections. Unlike the unlink endpoint, the revocation request goes to `auth.claude.com`, takes the app's client authentication in place of the operator service account, needs no beta header, and can target a single connection. In Python:

```python
import os
from pathlib import Path

import httpx2  # comes with the Anthropic SDK

assertion_file = Path(os.environ["CLIENT_ASSERTION_FILE"])


def revoke(connection_id):
    response = httpx2.post(
        "https://auth.claude.com/v1/oauth/revoke",
        json={
            "connection_id": connection_id,
            "client_id": "clid_01ABcDeFgHiJkLmNoPqRsTuV",
            "client_assertion_type": "urn:ietf:params:oauth:client-assertion-type:jwt-bearer",
            "client_assertion": assertion_file.read_text().strip(),
        },
        timeout=10,
    )
    if not response.is_success:
        raise RuntimeError(f"Revoke failed: {response.status_code} {response.text}")
    return response.json()["revoked_connection_ids"]
```

The file named by `CLIENT_ASSERTION_FILE` holds the client assertion, a JWT for the app's **Expected audience**.